Retrieval Augmented Generation (RAG) runs in two stages in an application built on the Claude API. The first is a preprocessing step that breaks the document into smaller pieces called chunks. The second happens when a user asks a question: the application finds the chunks most relevant to that question and includes only those in the prompt sent to Claude.